**Briefing: Balyasny Asset Management's outlook on AI agents, September 2026**

**Who is speaking.** Charlie Flanagan is Chief AI Officer of Balyasny Asset Management (BAM), a global, multi-strategy investment firm that manages roughly $38 billion in assets with a team of roughly 2,000 investment professionals and staff. Anthropic published an interview with him about Claude Fable 5 on September 17, 2026. The points below are his statements, made when he was asked what comes next on the firm's AI roadmap.

**Scale already reached.** Flanagan said that some BAM teams were already running over 300 agents, meaning AI systems that are given an outcome and keep working until it is complete. These agents constantly analyze new data and information. He named two benefits for the teams: they reach insights faster, and they do not miss anything.

**A different starting question.** According to Flanagan, agents have altered what the firm asks when it takes up a piece of work. BAM used to build expert systems and teach people to automate the processes they already had. The firm now asks whether there is a better way to reach the outcome.

**His view of the limits.** In Flanagan's opinion, the tools, data and models had arrived at a point where they can do real work for hours on end. He said the limits are "really just our own imagination" and that it is up to people to keep reimagining what is possible.

**Forecast.** Flanagan described 2026 as the year of going "from people having tools to having teammates," and he expected agents to become more useful over time, complete more complex tasks and start to work proactively. He predicted that the next 12 months would be "incredibly exciting."